`thinking_delta` is the delta type that holds thinking text in a Claude API stream, and under the `thinking-token-count-2026-05-13` beta header it can also hold a token estimate. The two don't have to come together. In this event, `thinking` is an empty string while `estimated_tokens` reports about 150 reasoning tokens since the last estimate:

```sse
event: content_block_delta
data: {"type":"content_block_delta","index":0,"delta":{"type":"thinking_delta","thinking":"","estimated_tokens":150}}
```

The field can also be `null` on an event that has no estimate.